`prompts/get` is the request a Model Context Protocol (MCP) client sends to retrieve one specific prompt template. Its `params` hold the prompt's `name` and an `arguments` object, and those arguments may be auto-completed through the MCP completion API.

```json
{
  "jsonrpc": "2.0",
  "id": 2,
  "method": "prompts/get",
  "params": {
    "name": "code_review",
    "arguments": {
      "code": "def hello():\n    print('world')"
    }
  }
}
```

The example leaves out `_meta`, whose required fields every request MUST include in specification version 2026-07-28.